**Configuring a client for Claude Platform on AWS**

Claude Platform on AWS is Anthropic-operated access to the Claude Developer Platform through AWS infrastructure. Its SDK clients need two values before they can do anything: an AWS region and a workspace ID. Each can be passed as a constructor argument or set in the environment, as `AWS_REGION` and `ANTHROPIC_AWS_WORKSPACE_ID`. The client has no default for either one.

The region appears in the hostname of every request. Endpoints take the form `https://aws-external-anthropic.{region}.api.aws/v1/...`, and each call is signed with SigV4, the AWS request-signing scheme, under the service name `aws-external-anthropic`. Developers who have used `AnthropicBedrock`, the Amazon Bedrock client, may expect `us-east-1` to be assumed when no region is given. The Claude Platform on AWS client makes no such assumption.

The workspace ID does a different job. It routes requests to your Claude workspace.

When either value is absent, the SDK client throws while it is being constructed, so no request is ever sent. In Python, with both environment variables set, construction takes no arguments:

```python
from anthropic import AnthropicAWS

client = AnthropicAWS()  # reads AWS_REGION and ANTHROPIC_AWS_WORKSPACE_ID
```

Ruby shows the alternative, with both values given directly to the constructor:

```ruby
Anthropic::AWSClient.new(aws_region: "...", workspace_id: "...")
```